**Pocket card: Claude Managed Agents models by family**

Twenty model IDs work with Claude Managed Agents, the pre-built harness that runs Claude as an autonomous agent. Grouped by family:

| Family | Version 5.x | Version 4.x |
| --- | --- | --- |
| Fable | `claude-fable-5-2`, `claude-fable-5-1`, `claude-fable-5` | none |
| Mythos | `claude-mythos-5-2`, `claude-mythos-5-1`, `claude-mythos-5` | none |
| Opus | `claude-opus-5-6`, `claude-opus-5-5`, `claude-opus-5` | `claude-opus-4-8`, `claude-opus-4-7`, `claude-opus-4-6`, `claude-opus-4-5-20251101` |
| Sonnet | `claude-sonnet-5-6`, `claude-sonnet-5-5`, `claude-sonnet-5` | `claude-sonnet-4-6` |
| Haiku | `claude-haiku-5-5` | `claude-haiku-4-5-20251001` |

The twentieth is `claude-mythos-preview`, which has no version number in its ID. Only two IDs end in a date: the Opus 4.5 and Haiku 4.5 entries.

**Which object holds the model.** The model is part of the agent, together with the system prompt, tools, MCP servers and skills. It is not a property of the environment, which configures where sessions run. The session is the third piece: an instance of the agent running inside an environment, doing one specific task and generating outputs.

**Release status.** Managed Agents is a beta product, and its beta header value is `managed-agents-2026-04-01`.

**Platforms, all in beta.**

1. Claude API
2. Amazon Bedrock
3. Claude Platform on AWS
4. Claude Models on Google Cloud (Anthropic managed)

For items 2 through 4, expect some features and some session behavior to depart from what the Claude API does.